# Orchestrators and sub-agents: the Haiku and Opus pattern

An orchestrator and sub-agent design splits a job between two roles. The orchestrator plans the work and writes the final answer, while each sub-agent handles one narrow piece of it. The Claude Cookbook recipe "Using Haiku as a sub-agent", written by Alex Albert and published on March 13, 2024, applies this design in Python to financial reports.

The recipe asks how Apple's net sales changed from quarter to quarter in the 2023 financial year, and what drove the changes. Four earnings release PDFs hold the data. Claude Haiku 5.5 (model ID `claude-haiku-5-5`) serves as the sub-agent that extracts information from each PDF. Claude Opus 5.5 (model ID `claude-opus-5-5`) serves as the orchestrator, which produces the response and a matplotlib graph to go with it.

Opus also has a job at the start. A function named `generate_haiku_prompt(question)` hands it the user's question and has it write the instructions for the Haiku sub-agents, using this call:

```python
response = client.messages.create(model="claude-opus-5-5", max_tokens=2048, messages=messages)
```

In the recipe's sample run, the prompt that Claude Opus 5.5 wrote told each sub-agent that its output would be merged with what other agents extracted from the other quarters. It organized the task under headings that included document identification, total net sales for the quarter, net sales by category, net sales by reportable segment, and key contributors to changes in net sales.

The sub-agents never receive parsed PDF text. Financial statements are full of tables that traditional PDF parsers handle poorly, so the recipe turns every page into a base64-encoded PNG image and passes those images to Haiku.